A robotics startup on Claude Enterprise cancels a product line. Its workspace was one ongoing conversation in which Claude coordinated tasks in separate threads. The developer plans a loop that stops running work, removes each upload and clears stored notes before removing the workspace itself.

One call covers those steps. This is a project in the new projects experience, reported with `is_coordinated` set to `true`. For such a project, the Compliance API's Delete project endpoint removes the project along with its remote sessions, its attachments and the memory that Claude keeps for it. A session that is running stops.

After the call succeeds, the Compliance API stops returning what was deleted, and the stored content is then erased. Some content can still remain, such as certain remote sessions and artifacts that sessions published. The call requires `delete:compliance_user_data` and cannot be undone.